**How does a Zoom Team Chat bot know a webhook really came from Zoom? Which headers matter?**

It checks a signature on the request. The partner-built Zoom plugin for Claude, in the anthropics/knowledge-work-plugins repository, includes a Team Chat samples reference that analyzes official Zoom sample chatbots. It reports that all of them verify webhook signatures, and the shared pattern reads two request headers:

```javascript
const signature = req.headers['x-zm-signature'];
const timestamp = req.headers['x-zm-request-timestamp'];
```

The `x-zm-signature` header carries the signature to check. The `x-zm-request-timestamp` header supplies a timestamp that goes into the message the server hashes. The server then compares its own computed value against `x-zm-signature`.